**I set the wrong `client_id` on an OAuth credential in a Claude Managed Agents vault and can't edit it. If I archive it, can the new one point at the same MCP server URL, or is that URL used up?**

You can reuse it. Each credential in a Claude Managed Agents (beta) vault has a credential key, which is either its `mcp_server_url` or its `secret_name`. When you archive the credential, the secret payload is purged, but the key stays visible on the archived record and is freed for a replacement credential.

That makes archive-and-recreate the way to fix your mistake. Structural fields (`mcp_server_url`, `secret_name`, `token_endpoint`, `client_id`) are locked after creation, so archive the old credential with `POST /v1/vaults/{id}/credentials/{cred_id}/archive`, then create a new one with the same `mcp_server_url` and the corrected `client_id`.